**Decision guide: when a tool is missing during a call-list run**

The `call-list` skill in Anthropic's Small Business plugin builds an owner's daily call list from several connected tools. What it instructs Claude to do when one is unavailable depends on the tool.

**HubSpot is unreachable.** Stop and tell the owner. Lead scoring requires CRM data, so the run does not continue.

**Mail is unreachable.** Skip the email-context pull and the follow-up drafts, and put this note in the output: "Mail not connected — email context and follow-up drafts skipped". Calendar blocking still runs.

**Google Calendar is unreachable.** Skip calendar blocking and note the skip.

**The lead-data connector is unreachable, or the owner declines the spend.** With Apollo or Clay connected, enrichment supplies company fit for leads that have no company on file. Enrichment is metered, so `lead-triage`, the skill that does the scoring, asks once about the credit cost. Claude passes that question to the owner and does not answer it. When enrichment does not happen for either reason, company fit stays flat for those leads, and the output must say so instead of presenting the order as fit-ranked.

**The owner wants a tool that isn't connected or listed.** Offer `build-connector`. It checks the connector directory first and otherwise connects through Zapier; it never hand-builds against a raw API. The connectors named in `call-list` are described as "the tested paths, not a wall." After the connection exists, the new tool joins the skill as another optional connector, under the same approval gates.